**Q: Doesn't trimming a system prompt trade quality for savings? Ours was tuned for Claude Opus 4.8 and now runs on Claude Opus 5.**

In Anthropic's August 2026 support-desk evaluation, both numbers improved. A prompt audit removes patterns written for an older model. On 44 deterministically graded support tickets, auditing prompts written for Claude Opus 4.8 cut the cost per ticket on Claude Opus 5 by 14% and raised correctly resolved tickets from 92% to 97%. The 14% comes from unrounded means; the rounded costs were 3.43 US cents per ticket before and 2.93 after. The accuracy gain has a 95% confidence interval of 3 to 8 points, so treat the 5 points as an estimate within that range.